An IT helpdesk utility needs Claude to read a vendor's web article and inspect the employee's machine. The team currently downloads pages with its own scraper and pastes them into prompts.

The Claude API's web fetch tool can do the reading. It is a server tool, run by the API, and it shares one `tools` array with user-defined client tools that your code runs. In Python:

```python
tools = [
    {"type": "web_fetch_20250910", "name": "web_fetch", "max_uses": 5},
    {
        "name": "run_command",
        "description": "Run a shell command on this computer and return its output.",
        "input_schema": {
            "type": "object",
            "properties": {
                "command": {"type": "string", "description": "The command to run"}
            },
            "required": ["command"],
        },
    },
]
```

The server tool entry is identified by its versioned `type` and `name`. The custom entry supplies `name`, `description` and `input_schema`. Claude can call both in the same group of parallel calls.